Breach of the implied covenant of good faith and fair dealing has five baseline elements in the claim-chart skill of Anthropic's claude-for-legal repository, taken from Restatement (Second) of Contracts § 205 and CACI 325. A contract existed; plaintiff did all or substantially all that it required; all conditions for defendant's performance occurred; defendant unfairly interfered with plaintiff's right to receive the contract's benefits; and plaintiff was harmed by that conduct. According to the template, most states recognize the claim. New York does not treat it as an independent tort (limited to the insurance context), while California requires a contract and treats it as a separate cause of action from breach of contract.